Workspaces, Console settings and a Zero Data Retention arrangement all fail to carry over when a company sets up Claude Models on Google Cloud (Anthropic managed). Setup creates a new Anthropic organization that stands apart from any the company already has. Stored resources stay behind too: files, skills, batches and Managed Agents resources remain in the old organization, so code that calls Claude through the Google Cloud project won't find them in the new one.